Two apps are on a product manager's roadmap. One shows a person their own Zoom inbox inside a planning tool, and the other must read from every inbox in the company's account. She asks whether the same permission serves both.

Zoom's classic OAuth scopes, the named permissions an app holds, offer a different Mail read scope for each case. The classic scopes reference in the Zoom plugin for Claude (`anthropics/knowledge-work-plugins` repository) describes `mail:read` as "Read user’s own mailbox content." It describes `mail:read:admin` as "Read all mailboxes' content under the account, and account level settings."

The planning tool only needs the user's own mailbox, so `mail:read` matches it. The company-wide app needs `mail:read:admin`, which reaches all mailboxes under the account and also covers reading account-level settings.